**Already moved the certificate files into place on Docker Compose?**

No reload line and no failure in the `mcp-proxy` log, after you replaced the certificate files with `mv` or `install`, means that the proxy of your Claude Enterprise MCP tunnel missed the change. Creating both containers again fixes it, since they come up with the new files. For a renewal that the proxy notices, overwrite the old files from the deployment directory using `cp`, where `/path/to` stands for the location of the new ones:

```bash
sudo cp /path/to/tls.key data/tls.key && sudo cp /path/to/tls.crt data/tls.crt
```